A site reliability engineer is connecting Claude Code to an external tool server that asks her to sign in through a browser. She approves the request, but the browser's jump back to her machine never lands, and the sign-in stays unfinished.

She is in the middle of OAuth authentication for an MCP server. The process normally ends with an automatic redirect to localhost, and that redirect is the step that failed for her. Claude Code 2.1.63 added a manual URL paste fallback for this situation. If the automatic localhost redirect doesn't work, she can paste the callback URL, the address the redirect was heading for, to complete authentication. The automatic redirect remains the first route, and the paste is the fallback available from version 2.1.63.